# Decision Guide: Four Configuration Choices in Claude Code

These choices follow from changes made in Claude Code 2.1.229 and 2.1.232.

**Which name should a marketplace setting use?** Either name in each pair is accepted as of 2.1.232, when the friendlier aliases were added.

| Original setting | Alias |
|---|---|
| `extraKnownMarketplaces` | `additionalMarketplaces` |
| `strictKnownMarketplaces` | `allowedMarketplaces` |

**Where should `sandbox.ripgrep` be set?** This setting overrides the ripgrep binary that the sandbox uses. Put it in user settings, managed settings or `--settings`, the only places 2.1.232 honors it from. A value in project settings can no longer override the binary. If the override is server-managed, expect the managed settings approval dialog to require approval, and the same holds for `sandbox.bwrapPath` and `sandbox.socatPath`.

**When does a `command` source fit?** Choose this plugin marketplace source type, added in 2.1.229, when a local command such as an IDE can print the plugin directory. The directory is resolved again in each session and applied with no restart. Add `mode: "link"` to use the directory in place.

**Should workflow staggering stay on?** A workflow fan-out starts several sibling agents. Version 2.1.229 staggered the siblings that share a prompt prefix, so that subsequent agents read the cached prefix rather than pay for it a second time. Leave it alone to keep that behavior, or turn it off with this environment variable:

```bash
CLAUDE_CODE_WORKFLOW_PREFIX_STAGGER_MS=0
```